Update Bundle Repositories, one of the Claude API's beta organization endpoints for Claude Tag, puts a condition on new entries. The endpoint replaces a Bundle's lists of GitHub repositories, which grant Claude write access or read-only access. Any entry in the request that the list does not already hold must be available to the organization. The condition is stated for entries being added to a list, meaning those absent from it before the update.